# Code review: a Python agent moving from Claude Opus 4.1 to Claude Opus 5.6

The application code under review was written for Claude Opus 4.1. Every name in it belongs to the application.

```python
LONG_EDGE_LIMIT = 1568
VISUAL_TOKEN_LIMIT = 1568

def is_config_path(raw_input_json):
    return '"path": "etc/app.conf"' in raw_input_json

def after_tool_call(count, text_block):
    if count % 3 == 0:
        force_status_message()
    show(text_block)
```

**Image constants.** These values feed the code that rescales point and bounding-box coordinates. Claude Opus 5.6 has limits of 2,576 pixels on the long edge and 4,784 visual tokens, and rescaling with the 1,568 values can yield wrong coordinates.

**`is_config_path`.** Searching raw JSON is fragile, because Claude Opus 5.6 might escape forward slashes or Unicode characters differently from Claude Opus 4.5 and 4.1. A tool call's `input` should be read with a standard JSON parser. String parameters now also retain leading and trailing newlines, a change from Claude Opus 4.1, so any exact-match tool needs checking.

**Forced status messages.** Claude Opus 5.6 produces progress updates by itself on long agentic tasks. The every-third-call schedule, a pattern to revisit in code from Claude Opus 4.6, 4.5 or 4.1, should give way to a prompt that asks for updates.

**`show(text_block)`.** When Claude Opus 5.6 answers through a tool such as a user-messaging tool, its response to the tool result might lack a `text` block. The call needs a guard.

```python
import json

LONG_EDGE_LIMIT = 2576
VISUAL_TOKEN_LIMIT = 4784

def is_config_path(raw_input_json):
    return json.loads(raw_input_json)["path"] == "etc/app.conf"

def after_tool_call(text_block):
    if text_block is not None:
        show(text_block)
```